**The complete `multiagent` value of a two-tier research lead**

`multiagent` on the lead of a Claude Managed Agents (beta) research team with a cheap worker holds a `type` and two enabled blocks. `subagents` governs threads the lead spawns, and `workflows` governs workflow runs, which handle work with many pieces. In the Python SDK, `worker` is an agent created earlier on `claude-haiku-5-5`:

```python
multiagent={"type": "multiagent_20261001",
            "subagents": {"type": "enabled", "predefined_agents": [worker.id, {"type": "self"}],
                          "inline_agents": {"type": "disabled"}},
            "workflows": {"type": "enabled", "predefined_agents": [worker.id],
                          "inline_agents": {"type": "disabled"}}}
```

Both blocks disable `inline_agents`. Only `subagents` lists `{"type": "self"}`, the entry for a copy of the lead.